**Q: We haven't picked between Bedrock, Vertex, Foundry, and a gateway yet. Is there anything we need regardless? Also, if someone loses a token, can Anthropic support reissue it?**

All four third-party connection paths for Claude's Office add-ins share two baseline requirements. You need Claude for Excel, PowerPoint, Word, or Outlook installed, either from Microsoft AppSource or via admin deployment. You also need Microsoft 365 with Entra ID, which handles admin consent and token issuance. Claude for Outlook has extra requirements for Microsoft Graph consent and model versions, and each path adds its own items.

For a lost token, go to your own IT team. They manage the resources behind the connection path, such as a gateway token or a Foundry resource key, and Anthropic cannot provide or reset those credentials.